Scrolling through rejected sign-ins on her authorization server, Mei, an identity administrator, spots an unfamiliar identifier at about the time Claude failed in a new channel. She is tempted to paste it straight into the allow list.

One check comes first. In Claude Tag's federated agent access, the subject is the value in Claude's identity token that identifies the agent, and rules can list exact subjects. Before adding a subject to any rule, Mei confirms that it starts with her organization's **Subject prefix**:

```
wimse://identity.anthropic.com/org/<your organization ID>/agent/
```

She compares the organization ID in the logged value with her own. If the value fails this check, she must not add it. The same check applies whether the rule is a trust policy, attribute condition, IAM grant, VPC Service Controls rule, gateway, or authorization server.